**Prompt review: a research request with no context**

A bakery owner drafted this prompt for an AI research task:

```
Tell me about zoning laws.
```

The review below applies Description, the skill that Claude Academy's AI Fluency for Small Businesses course defines as communicating your vision so the model can act on it. Description means telling the AI what good looks like in a clear, specific, well-structured prompt.

**Comment 1: no business context.** The course says effective Description explains what the business does, what the owner is trying to accomplish, and what the owner specifically needs to know. The draft supplies none of the three.

**Comment 2: the preparation was skipped.** Before prompting about regulations, compliance requirements or industry trends, the course recommends settling four points: the exact regulation, policy or trend; the business context, covering products, location, customers and why the topic matters; the information needed, such as business impact, compliance steps, deadlines, costs or competitive considerations; and the time frame or geographic scope.

**Revised prompt:**

```
I run a bakery in [city, state] that sells bread and pastries to
neighborhood walk-in customers. I am considering a second location,
so I want to understand the local zoning laws that would affect where
I can open it. Tell me the likely impact on my plan, plus any
deadlines and cost implications. Cover local rules only, and include
changes from the past year.
```

**Comment 3: expect another round.** The revision is still a first attempt. The course treats the cycle of describing a request and judging the answer as iterative, so whatever the owner learns from this response should shape the wording of the next prompt.